**Starting a new deck or extending an old one with Brightdeck**

The Brightdeck plugin in the Claude marketplace (A.I. Slides by Brightdeck) covers two different situations: making a presentation that doesn't exist yet, and working on one that a team has already built.

| | New presentation | Existing presentation |
|---|---|---|
| Starting material | A topic, outline or prompt, or documents, reports and rough notes | A PowerPoint deck the user already has |
| What Brightdeck does | Generates a full presentation or turns the material into a slide deck | Adds slides to the deck or edits it |

For a new presentation, the choice is mainly about input. Someone with only a subject in mind can give Brightdeck a topic or prompt, someone with a structure can give an outline, and someone holding a finished report or loose notes can have that text converted into slides.

An existing deck raises a different concern, which is whether additions will look out of place. Brightdeck's listing says that new slides match the deck's fonts, colors and layouts. By its account, adding slides doesn't break the design, and the rest of the presentation stays exactly as the team built it.

Among the tools that Brightdeck lists, three have names that refer to creating a presentation: `deck_create_presentation`, `deck_create_presentation_v2` and `deck_create_blank_presentation`. One refers to updating: `deck_update_presentation`. They appear alongside `deck_answer_questions`, `deck_approve_plan` and `deck_get_task_status`.